Update Session, the beta Managed Agents endpoint at `POST /v1/sessions/{session_id}` in the Claude API, takes three optional headers. `anthropic-version` is a string, `anthropic-beta` is an array of beta values, and `anthropic-workspace-id` is a string. Anthropic's example request to `api.anthropic.com` sets the first two as follows:

```
anthropic-version: 2026-10-21
anthropic-beta: managed-agents-2026-04-01
```